Midway through a long chat, a kite-surfing school's lesson planner gets a request from `claude-opus-5-6` to check the weather with no place given. The student has already answered several questions, so starting over is unattractive.

The Claude API lets the conversation continue. Answer the invalid `tool_use` block (Claude's call) with a `tool_result` block that names the problem and carries the error flag:

```json
{
  "role": "user",
  "content": [
    {
      "type": "tool_result",
      "tool_use_id": "toolu_01A09q90qw90lq917835lq9",
      "content": "Error: Missing required 'location' parameter",
      "is_error": true
    }
  ]
}
```

Claude can then call the tool again with the missing information filled in. Put a limit on how many retries the loop allows. An invalid call usually means Claude lacked enough information, so during development the best approach is retrying the request with more-detailed `description` values in the tool definitions.